The value `managed-agents-2026-04-01` and the date `2026-10-21` both appear in the example request for listing Claude Managed Agents on Amazon Bedrock, a beta operation served at `GET /anthropic/v1/agents`. The date goes in the optional string header `anthropic-version`. The Managed Agents value belongs in `anthropic-beta`, which is also optional and is typed as an array. In curl, the pair is written as follows:

```bash
-H 'anthropic-version: 2026-10-21' \
-H 'anthropic-beta: managed-agents-2026-04-01'
```